**We're moving cma-dispatcher to the GKE add-on, which I hear means direct mode. What does it need to be granted there?**

Yes, the GKE add-on needs the direct path (`-claim-mode direct`), because its admission policy bans every kubelet-issued credential in a sandbox pod. On that path cma-dispatcher needs these grants instead of the claim path's:

| resource | verbs |
|---|---|
| `sandboxes` | create, get, list, watch, patch, delete |
| `sandboxtemplates` | get |
| `secrets` | create |

They match what direct mode does. The dispatcher builds a Sandbox from the SandboxTemplate itself and writes a Secret holding a fresh per-sandbox nonce, which the pod presents to prove its identity. If you install with the chart, setting `platform: gke` adds these grants.